**What `{"type": "coordinator"}` can and cannot do**

In Claude Managed Agents (beta), `coordinator` is the earlier of two types for an agent's top-level `multiagent` field. It takes an `agents` list and lets the agent delegate to those entries only. It has no ability to start workflow runs, the background runs in which many agents work through a job in phases. Those require the newer `multiagent_20261001` type. The block looks like this in Python, where `reviewer` and `test_writer` are stored agents:

```python
multiagent = {"type": "coordinator", "agents": [reviewer.id, test_writer.id]}
```